The mockup for a film post-production house's admin console shows a "Remove" button for Claude Enterprise chats and files, with a small "Undo" link beside it. The developer wiring it up assumed that removed items wait in a trash folder for a while.

A hard-delete through the Compliance API doesn't work that way. Whoever calls the `DELETE` endpoint removes the content permanently. It is not retained, and no recovery window follows, so the Undo link would have nothing on Anthropic's side to restore from.

The fix is in the order of operations. First retrieve the target content through the Compliance API, then write it to your own archive, and only then issue the delete. The same order applies to any workflow that might trigger a hard-delete, including automated ones that enforce data loss prevention rules. Any copy that the console shows afterward comes from that archive.